Three pieces must be present before a linked customer's Claude organization picks up the cost of a Claude API request under Linked billing (beta). The API needs to know whose connection to use, so the `anthropic-user-profile-id` header names the profile holding it. A wrong ID that matches another linked customer silently bills that other organization, so verify it on every call. The request also carries the beta header `user-profiles-billing-2026-10-01`. The last piece is the body field that selects the customer as payer, `billing_policy`:

```python
billing_policy={"type": "billing_policy", "bill_to": "user_profile"}
```